A research tool that first gathers sources and then writes a report can announce each stage to the client as it begins. In the Python SDK for the Model Context Protocol (MCP), the server does this by defining the tool with `async def`, placing an awaited log message and progress update ahead of each stage, and declaring a `context: Context` parameter that supplies those methods.

```python
@mcp.tool(
    name="research",
    description="Research a given topic"
)
async def research(
    topic: str = Field(description="Topic to research"),
    *,
    context: Context
):
    await context.info("About to do research...")
    await context.report_progress(20, 100)
    sources = await do_research(topic)

    await context.info("Writing report...")
    await context.report_progress(70, 100)
    results = await generate_report(sources)

    return results
```